A podcast transcription service bills its show-notes feature to each studio's Claude organization. After a database mishap, one studio's access token is gone. The developer worries that asking the studio to approve once more will produce a second link and orphan the stored ID.

With Linked billing (beta, Claude API), a studio's approval creates a connection between its organization and one of the service's user profiles. This studio's connection has the `billing:attribution` scope alone. If the studio approves `billing:attribution` again for the same profile, the code exchange returns the same connection ID and a new access token.

So the service sends someone with the Admin or Billing role in the studio's organization through approval with that same scope, exchanges the code, and stores the new access token. This holds for `billing:attribution` alone; repeating `billing:attribution offline_access` returns `invalid_grant` instead.